**Troubleshooting: held plugin changes and unexpectedly slow turns in Claude Code**

These symptoms relate to prompt caching, in which the API reuses the unchanged start (prefix) of each request.

**A plugin added to the `--plugin-dir` folder didn't take effect, and a notice appeared.**
In interactive sessions on v2.1.265 or later, adding or removing a plugin in that folder normally applies at once. Claude Code holds the change when applying it would trigger a full re-read of the conversation. Run `/reload-plugins`, as the notice says.

**After `/reload-plugins` in the desktop app, a plugin's MCP server change is missing.**
This is expected. Since v2.1.260, the command works in sessions with no interactive terminal when typed directly into the session, including the desktop app, the Agent SDK and non-interactive mode with `-p`. There the reload covers everything except plugin MCP server changes.

**The turn after denying `Bash` was slow.**
A deny rule with a bare tool name stops Claude from calling that tool starting with the next request. The rule can come from a settings file edit or from `/permissions`, including mid-turn. If tool search is unavailable or disabled, Claude Code removes the tool's definition and the cache is invalidated, and taking the rule out later has the same cost. With tool search active, the default on supported models, the prefix survives, so look for another cause.

**`/compact` was expensive after resuming an old session.**
Compaction produces its summary through a separate request containing the system prompt, tools, history and a final summarization instruction. After a break longer than the cache lifetime, no cache remains, and that history is processed as uncached input. Run mid-session with a warm cache, the same request reads the prefix from the cache and costs far less than the context size implies.